The **Desktop usage** page for Claude Desktop third-party (Desktop 3P) deployments uses two time conventions and one label that differs from the app. Days are in UTC. The exception is the times of Claude Code settings downloads, which appear in the time zone of the viewer's browser. Activity from the Code tab of Claude Desktop is labeled **Claude Code** on this page.